**Timeline: From Connecting Artemis to Broader Detection Coverage**

Artemis is an AI-native security platform built on Claude. Anthropic's case study gives several time markers for what customers see after they start, arranged here from earliest to latest.

**Within minutes of the first data source.** Customers begin receiving environment-specific intelligence. In place of generic rules, Claude-powered agents build a living model of the customer's environment that covers every entity, asset, behavioral baseline and cross-source relationship. Each new event is then evaluated against the full context of the user, system and organization.

**In less than an hour.** Integration is complete.

**From day one.** Detections specific to the environment are built and tuned automatically. The case study credits Artemis with a 90% increase in detection coverage using this approach.

**Within 24 hours of initial integration.** The case study also cites environment-specific intelligence that highlights security posture gaps and cloud spend optimization opportunities.

**Within the first week.** One global financial services customer went from initial integration to over a hundred environment-specific detections. They covered credential access, lateral movement and persistence techniques that the customer's previous tool had missed entirely. This marker describes that single customer's experience.

**In ongoing operation.** A second example concerns investigation time. The security team at one enterprise customer averaged two hours per investigation before adopting Artemis. Afterward, the same cases yielded structured, evidence-cited reports and response actions in less than five minutes.